# Worked example: moving a tutoring app off Claude Sonnet 5 on Vertex AI

A team runs a tutoring app on Claude Sonnet 5 through Google Cloud Vertex AI. It wants to add instructions partway through a session, scope some of them to a turn, and raise effort for hard questions.

**Adding instructions.** This calls for mid-conversation system messages. The platform is not the obstacle, since the feature is GA on Vertex AI, the Claude API, Claude Platform on AWS, Amazon Bedrock and Microsoft Foundry. The model is: Claude Sonnet 5 does not support it. Models that do are Claude Sonnet 5.5 and 5.6, Haiku 5.5, Opus 4.8, 5, 5.5 and 5.6, Fable 5, 5.1 and 5.2, and Mythos 5, 5.1 and 5.2. The team selects Claude Sonnet 5.6.

**Scoping to a turn.** Turn-scoped system messages, which use `clear_at`, follow that same model list and are in beta on those five platforms. Vertex AI, like Bedrock, needs `mid-conversation-system-clear-at-2026-08-21` passed as a beta value.

**Raising effort.** Per-message `effort` goes in a system message's `output_config`, and Claude Sonnet 5.6 supports it. It is in beta on all five platforms under `mid-conversation-output-config-2026-07-01`. Vertex AI and the Claude API open it to any organization that sends the header.

**A consequence of the model choice.** The app sometimes edits earlier conversation history. History-editing enforcement for thinking blocks applies to all accounts on Claude Sonnet 5.6, as it does on Claude Opus 5.6, Claude Fable 5.2 and Claude Mythos 5.2. The team therefore looks at the thinking block-binding controls (`thinking.block_binding` with `input_transformations`), whose beta Vertex AI takes as an HTTP header:

```
anthropic-beta: thinking-binding-controls-2026-08-01
```

For any place where that header is rejected, the team plans strip-and-retry as the fallback.